**So I interrupted our weekly cleanup agent, and someone also revoked Google Cloud access for good measure. Are we safe from next week's run?**

Not yet. A scheduled Claude Managed Agents (beta) agent on Claude Models on Google Cloud (Anthropic managed) needs two actions, and revoking Google Cloud access performs neither.

1. Send `user.interrupt` to the running session. You've done this part.
2. Act on the deployment, which holds the schedule. Pausing it prevents new scheduled runs, though manual runs are still allowed. Archiving it ends the schedule permanently.

Until step 2 is done, next week's run is still scheduled. The reverse gap exists too: pausing or archiving a deployment leaves sessions that are already running untouched, which is why the interrupt is needed.